Files that a web page delivers are untrusted, so where they land matters when a model drives a browser through the Anthropic Python SDK's browser toolset (`browser_toolset_20260801`). They should not arrive under any directory listed in `upload_roots`, nor anywhere the model's other tools can get at them. Configure the driver, your subclass of `BetaAbstractBrowserToolset20260801`, with a single directory used only for downloads, such as `/task/downloads` placed next to `/task/uploads` and not inside it.